No region argument and no region environment variable: can a Bedrock client still be constructed on the `anthropic` Python SDK 1.x? It can, provided the AWS profile in use has a region configured. Once `aws_region=`, `AWS_REGION` and `AWS_DEFAULT_REGION` yield nothing, `AnthropicBedrock` and `AsyncAnthropicBedrock` turn to the boto3 session and, new in 1.x, honour `aws_profile` for this lookup. Without a region there either, the constructor raises `ValueError`.